**Template: writing up a prompt cleanup as a latency proposal (Claude API)**

Use this outline when proposing edits to a Claude API prompt in the hope of a shorter wait. It follows the way `/claude-api latency-optimize` handles the question.

**1. Contents.** List what the prompt holds today: instructions, examples, reference text.

**2. Candidates for removal.** Say what could go. Check the text against the pattern tables and keep list of `/claude-api prompt-audit`, which are the reference for dated, repeated and contradictory instructions. Reading against them is enough at this stage, so leave out the subcommand's billed checks, its full report and its diff.

**3. Part of the wait affected.** State which portion of the wait a shorter prompt moves. The latency guide files this under its Input tokens lever. If the idea is rewording and not cutting, the relevant lever is Output tokens, and the write-up should say both where wording can shorten the wait and where it can't.

**4. Findings.** Give each one three fields: location, pattern, edit. For an imagined meeting-notes summarizer:

| Where | Pattern | Proposed edit |
|---|---|---|
| `system`, opening and closing paragraphs | Repeated instruction | Keep one statement of the bullet format |
| `system`, tone and length sections | Contradiction | Decide between "exhaustive" and "five bullets at most" |

**5. Status.** Mark every row "proposal". An edit becomes a win only after two results exist for this workload: the project's eval (its test of answer quality) shows quality held, and a measurement shows the wait fell. Timings taken without an eval carry the label "quality not checked".